**Which event types should my preview loop match on?**

*I'm wiring up Python for a Claude Managed Agents session: ask one question, show the answer live. What's the checklist of events, and where does the send call go?*

Open the session-level stream as a context manager with previews enabled, then send input inside it. Deltas reach only a connection that opted in, while it's open. This feature is in beta.

```python
with client.beta.sessions.events.stream(
    session.id, event_deltas=["agent.message"]
) as stream:
    client.beta.sessions.events.send(
        session.id,
        events=[{
            "type": "user.message",
            "content": [{"type": "text", "text": "List the repo's modules."}],
        }],
    )
    for event in stream:
        match event.type:
            case "event_start": ...
            case "event_delta": ...
            case "agent.message": ...
            case "span.model_request_end": ...
            case "session.status_idle":
                break
```

In order, the five branches begin a preview, extend it, replace it with the authoritative message, close unreconciled previews, and stop reading.